Three shell requests arrive in a single response while Claude prepares a newsletter archive for a local-history society: create a folder, move into it, unpack the issues. The developer's handler runs the first, replies at once, and plans to send the others in later messages.

The bash tool on the Claude API (`bash_20250124`) handles this case differently. Claude can return several `tool_use` blocks, each a request for one command, in the same response. The application runs them one after another in the order given, all in the same bash session. It then returns every `tool_result` block together in one `user` message, rather than in separate messages.

Order and session both matter here. The unpack command relies on the working directory that the second command set, and the second relies on the folder that the first created. The developer collects three results and sends them once.